**Claude Code 2.1.327: arrow keys on permission prompts**

Claude Code 2.1.327 changed keyboard movement on most of its permission prompts. The arrow keys now stop at No instead of wrapping around the list of answers. Number keys were covered as well: typing a number past the last answer moves the selection to No. The change applies to most permission prompts, not to every one.